The Friday team meeting keeps overrunning because each banker reports on a transaction differently. One recounts its whole history, and another forgets to mention a problem. The managing director who chairs it wants the same short format from everyone.

The Weekly Deal Review step of the deal-tracker skill, found in the investment-banking plugin of Anthropic's anthropics/financial-services repository, has Claude generate a summary for weekly team meetings. Each active deal gets five items:

1. One-line status update
2. Key developments this week
3. Upcoming milestones (next 2 weeks)
4. Blockers or risks
5. Action items for next week

The time windows differ. Developments cover the current week, milestones look 2 weeks ahead, and action items cover next week. Blockers or risks have their own slot, so every active deal's entry includes a place to raise problems.